The payment demand skeleton in the `/demand-draft` skill (litigation-legal plugin, Anthropic's claude-for-legal repository) is a fallback template for when no seed doc exists. It has seven parts. One paragraph covers the parties and relationship context. The facts follow, giving the obligation, its origin in a contract section, invoice or order, and dates. Next comes the default: what is owed, when it was due, and what happened or didn't. The demand states a specific amount, deadline and method of payment. Consequences cover referral to counsel, interest, fees, collections and litigation. A preservation notice, if relevant, and a signature block close the letter.